Should a required value like `protocolVersion` be a top-level field of a Model Context Protocol (MCP) request, leaving only optional and extension-provided values in metadata? That split was floated as one possible answer to a concern that the per-request `_meta` field could become overloaded over time. It was not presented as a rule. The concern was recorded as an open question deserving broader discussion in SEP-2575, "Make MCP Stateless" (created 2025-06-18), a document preserved as history while the current specification remains the authority.